**Unsent `#add_tools` / `#remove_tools` changes (Anthropic Ruby SDK)**

`#add_tools` and `#remove_tools` send mid-conversation tool changes as messages in the Anthropic Ruby SDK's beta tool runner, with the `inline-tools-2026-09-15` beta. Changes that are still waiting when the run ends are never sent. This holds even when `#compact_before_next_turn`, the `compact-2026-09-04` beta method that schedules a summary to replace the runner's messages, compacts after that last turn.